A ceiling of 0.24, reached by the de novo fold Top7, was the highest score any negative earned against PD-L1 when mean ipSAE interface confidence was taken over fast ESMFold2, full ESMFold2 with alignment, and Protenix with alignment. Next came an anti-EGFR adnectin (0.22), an anti-HER2 DARPin (0.16) and brolucizumab (0.15). All thirteen negatives, made up of two negative anchors and eleven proteins presumed but never assayed to be non-binders, finished under 0.25, with no single seed of any program getting to 0.5. These computed results come from the back-tests page of Binder Gauntlet, in Anthropic's life-sciences repository on GitHub.